**Q: Does the network setting on a Claude Managed Agents environment also rein in the search and fetch tools?**

Only one choice does. Among the environment's `networking` options, `limited` alone restricts `web_search` and `web_fetch`. Under any other choice, the networking setting places no restriction on those two tools.

So if the environment isn't `limited`, control the web tools through the `agent_toolset_20260401` toolset itself. You can disable them with `enabled: false` in `configs`, or narrow them with `allowed_domains` or `blocked_domains`. Doing so matters because the bare toolset enables both tools. When the environment is `limited` and you do enable a web tool for known sites, those sites also belong in the environment's `allowed_hosts`.